Who can open Security Center? A decision guide for Claude Enterprise

Security Center lets Claude Enterprise Owners, and members they choose, review an organization's security settings for chat, Cowork, and Claude Code. The questions below settle whether a given person can open it and what to expect from it.

Is the person an Owner or the Primary Owner? If so, they can open Security Center.

Is the person a member with a custom role? Then the answer depends on what the role includes. A member whose custom role includes Security posture access can open Security Center. Owners, the Primary Owner, and members holding that access are the three groups Anthropic names.

Is the organization HIPAA-ready? In that case Security Center starts off, because Anthropic has it off by default for HIPAA-ready organizations.

Where does someone with access go? The page is on the web, under Organization settings > Security posture.

Does the person want to find and fix a weak setting? Security Center suits that purpose. When a control fails, the page explains why it matters and points to where it can be changed.

Does the person want proof of compliance? Security Center does not supply it. Anthropic presents it as guidance drawn from its own configuration best practices, and says it is neither a certification nor a guarantee of compliance with any law or standard.